**I've added the Zoom script to our Content Security Policy, so I assume the browser side of Zoom Virtual Agent is covered. Is that right?**

Not entirely. The Virtual Agent 5-Minute Runbook in the partner-built Zoom plugin, part of Anthropic's anthropics/knowledge-work-plugins repository, asks you to verify that the CSP allows four things: the Zoom SDK script, websocket, media and wasm execution. Allowing the script takes care of one of the four.

The runbook's browser or WebView readiness step has two further items. Verify that no blocker or proxy is stripping `zcc-sdk.js`. And if Zoom Virtual Agent runs inside a WebView, verify that JavaScript is enabled there.